`GET https://api.zoom.us/v2/report/daily` is Zoom's daily usage report endpoint. It takes two query parameters, `year` and `month`. According to the usage-reporting guide in the partner-built Zoom plugin for Claude, the response contains `dates[]`, `total_meeting_minutes`, `total_meetings` and `total_participants`. The guide's quick-start request sets the year to 2024 and the month to 1:

```bash
curl -X GET "https://api.zoom.us/v2/report/daily?year=2024&month=1" \
  -H "Authorization: Bearer {accessToken}"
```